**My team uses Claude Platform on AWS. What does the full curl request look like for archiving a thread in a Managed Agents session?**

Send a SigV4-signed POST to the regional `aws-external-anthropic` host:

```bash
curl https://aws-external-anthropic.$AWS_REGION.api.aws/v1/sessions/$SESSION_ID/threads/$THREAD_ID/archive \
    -X POST \
    -H 'anthropic-version: 2026-10-21' \
    -H 'anthropic-beta: managed-agents-2026-04-01' \
    --aws-sigv4 "aws:amz:$AWS_REGION:aws-external-anthropic" \
    --user "$AWS_ACCESS_KEY_ID:$AWS_SECRET_ACCESS_KEY" \
    -H "x-amz-security-token: $AWS_SESSION_TOKEN" \
    -H "anthropic-workspace-id: $ANTHROPIC_AWS_WORKSPACE_ID"
```

The region appears twice, once in the hostname and once in the signing string. Beyond the session and thread IDs, the command reads your AWS access key ID, secret access key, session token and workspace ID from the environment. Archive Session Thread is a beta endpoint, and the `anthropic-beta` header carries the Managed Agents beta name.